**Q: If the desk_agent assistant thinks an estimate looks off compared with the accident story, can it add fraud points for that?**

Its own impression isn't enough. The fictional Acme Insurance manual in the claude-cookbooks desk_agent eval has a fraud indicator called "Damage inconsistent with described facts", and step 9.9 permits scoring it in two cases only. One is that the appraiser says so in the file notes. The other is that two or more estimate lines were removed under step 9.4 item 1, the area check that drops catalogue lines whose area is not among those the appraiser confirmed. Beyond those cases the assistant is told plainly: "Do not score it on your own view of the estimate."